"Before launch" is the first part of "Introduction to evals", a course on Claude Academy. It contains three lessons, listed in this order:

1. "When to use what model"
2. "Build a minimum viable eval"
3. "Iterate the prompt before you upgrade the model"

As the titles indicate, the part moves from choosing a model, to creating a minimal eval, to revising a prompt ahead of any model upgrade.